For an upcoming committee meeting, a college librarian has been asked to gather Anthropic's research on how people learn and work with Claude. She has been searching for papers one at a time and cannot tell whether she has missed any.

Claude Academy's "Collaborating with AI" collection groups four Anthropic Education Reports in one place:

- "Anthropic Education Report: The AI Fluency Index"
- "Anthropic Education Report: How people check Claude's work"
- "Anthropic Education Report: How university students use Claude"
- "Anthropic Education Report: How educators use Claude"

She can open the collection and look under the "Anthropic Education Reports" heading. Committee members focused on campus use can start with the reports on university students and educators.